The Bitsight MCP server links Claude to an organization's Bitsight data and to the full Bitsight API. A user does not build an integration or write API calls by hand; they ask in plain language. According to the Bitsight listing in the Claude marketplace, Claude then finds the right operation across 1,000+ endpoints covering security ratings, findings, alerts, vendor portfolios, third-party risk, and threat intelligence.